Two Plugins in the same plugin marketplace cannot share a name. A Claude Enterprise administrator who uploads a manifest whose `name` is already in use there gets a 409 from the Claude Plugins API's Create Plugin endpoint, `POST /v1/organizations/plugins`. To find what is in the way, look at `details.plugin_id`, which carries an ID in the case where a Plugin holds the name. The `error_code` for this conflict is `plugin_name_taken`.